`plan-options` is a planning skill in the Claude marketplace plugin Variations & Personalization for Etsy. It works out how product choices should be set up on Etsy by deciding what should be a variation (an option such as size or colour), what should be personalization (a text, dropdown or photo upload field for buyers) and what should be a separate listing. It is used when a seller has many sizes, colours or custom choices.